The `fallbacks` list of a Claude Messages API request may hold only models that support async tools whenever the request uses them, meaning that it has the wait tool, a running result, or a late result. One unsupported entry produces the 400 error `uses async tools, which that model does not support`. Go through the list and delete each such model or put a supporting model in its place. If no entry remains, leave `fallbacks` out of the request.